**The Request button on Claude Team plans**

**Request** is a button that appears on each connector in the Connectors Directory, Claude's catalog of MCP servers, for Team plan members who don't have permission to enable connectors. It takes the place of a connect action. Selecting it sends the request to the organization's Owners, and the label changes to **Requested** while the request is pending. The member sees the outcome the next time they open the connectors directory.